A transportation engineer signs in to Claude Desktop with his work account without any error. He reaches the home screen, opens the list where a model is chosen, and finds nothing in it. He wonders whether he signed in the wrong way.

That list is the model picker. In Claude Desktop connected to Claude for Government, the model picker shows the models that your organization gives you, so what appears there depends on the access the organization has granted. When you can sign in but the model picker is empty, the step to take is to ask your organization's owner to check your access.

The engineer sends the owner of his Claude for Government organization a note saying that sign-in works but no models are listed, and asks for his access to be checked.